**I'm new to Claude Code, and I keep babysitting my pull requests: a check goes red, I fix it, a reviewer comments, I fix that too. Is there anything that handles this for me?**

Yes, the Claude Code cloud feature called auto-fix for pull requests. Claude watches a pull request and responds automatically to CI failures and review comments. The prerequisite is the Claude GitHub App, which must be installed on the repository; you can install it from https://github.com/apps/claude.

Before enabling it, review your repository's automation. Claude can reply to review threads on your behalf, which can trigger workflows that run on `issue_comment` events. Consider leaving auto-fix off where a PR comment can deploy infrastructure or run privileged operations.